The Claude Office add-in manifest, built by the claude-for-msft-365-install plugin, needs only the keys of the chosen cloud path. Vertex takes `gcp_project_id`, `gcp_region`, `google_client_id` and `google_client_secret`. Bedrock takes `aws_role_arn` and `aws_region`. Foundry takes `azure_resource_name` with `azure_api_key`, or runs keyless with `azure_resource_name` plus Entra, Microsoft's identity service. An LLM gateway takes `gateway_url`, `gateway_token`, `gateway_auth_header` and `gateway_api_format`, and also `gcp_project_id` and `gcp_region` when `gateway_api_format=vertex`.